Staged rollout describes how some errors from the Claude API restrictions reach cloud sandboxes with `limited` networking in Claude Managed Agents (beta). The Claude API rejects certain calls from those sandboxes, and some of the errors arrive in stages. As a result, a call that succeeds today might still need to move out of the sandbox. Current success says nothing final about whether the call is on the list of restricted calls.